**Speed and Quality at Salesforce and Stripe: A Comparison**

Leaders from Salesforce and Stripe each appeared on Office Hours with Boris Cherny, the claude.com interview series, and both addressed whether more AI-written code means more defects. The figures below are those given by the guests or in their episodes.

| | Salesforce | Stripe |
|---|---|---|
| Guests | Muralidhar Krishnaprasad, President and CTO; Richard Pack, Distinguished Architect | Patrick Collison, CEO |
| How Claude Code is used | Thousands of engineers run teams of agents | About 36% of pull requests start as a prompt, with Claude Code working in an isolated dev box |
| Evidence of speed | 80 to 90% API coverage across decades-old products in months instead of a year | One engineer merged 600 AI-written pull requests in six months |
| Evidence of quality | Higher quality at 2x output | A single revert among those 600 |

**Salesforce.** Krishnaprasad and Pack explained why the company scores "effective output" over lines of code and how guardrails let its engineers ship faster with fewer bugs. Krishnaprasad put the result this way: "In a matter of a month or two we could clearly see the output go up 2x, with quality being higher. It's not 2x more bugs or 2x more issues."

**Stripe.** Collison framed the matter as two demands held together. "Stripe operates with five and a half nines of reliability," he said, a phrase that counts the nines in a reliability percentage. "At the same time, we want to be developing and launching new products and features extremely quickly."

The two quality claims differ in tense. Krishnaprasad reported an improvement Salesforce had already seen, while Collison's statement that AI will raise the quality of Stripe's code is an expectation.